Users of a recruiting tool browse past candidate-outreach jobs. Someone on page three flips the sort from newest to oldest and gets a 400 error, yet changing the rows per page works fine.

This follows from how cursors work when listing sessions in Claude Managed Agents (beta). The `page` value passed to `GET /v1/sessions`, taken from a response's `next_page` or `prev_page`, is opaque and encodes the `order` (`asc` or `desc`) of the request that produced it. Two changes return a 400 error:

- Reusing the cursor with a different `order`.
- Changing a `created_at` filter so that it excludes the cursor's position.

Other query parameters, including the remaining filters and `limit`, can change between paginated requests. That is why resizing the page succeeds. The fix is to drop the cursor and request the list without `page` when the sort flips or the new date range excludes the current position.